**Finding the C# version for a Managed Agents capability**

Multiagents, outcomes, webhooks and vault validation for Claude Managed Agents reached C# developers on 2026-05-06, in version 12.20.0 of the Anthropic C# SDK. Memory for Managed Agents came about two weeks earlier, on 2026-04-23, as a public beta in version 12.17.0. The foundation for both was laid on 2026-04-08, when version 12.13.0 introduced Claude Managed Agents support itself.